While preparing a talk on the history of developer tools, a university lecturer wants to know which product Anthropic called its first agent, and how it was shown to business audiences early on. The product is Claude Code. In the description of the webinar "AI agents in the Enterprise: Leadership lessons and demos from Box and Anthropic," it appears as Anthropic's "first agent product in research preview."

That webinar, presented by Anthropic and Box, included a live demonstration of Claude Code and agent capabilities, billed as "an exclusive first look." For accuracy, the lecturer should attribute the "first agent product" label to Anthropic and note that research preview was the status of Claude Code at the time of the webinar. The session is available on demand on claude.com.